The Similarweb plugin's page in the Claude marketplace illustrates its use with two example prompts. The first is "Show me Nike's traffic sources breakdown" and the second is "What keywords is Adidas ranking for?" Each names a brand and asks about it in ordinary language. The listing says that questions like these return real-time insights without the user having to switch tools.